Consider a proxy that sits between an app and the Claude API and closes a stream after a fixed period with no new text. When Claude thinks for longer than that period, the proxy cuts off a live response. Raising the timeout solves it, and so does resetting the timer on every event, whatever the event contains. The second approach works because the API keeps sending textless events during thinking, such as `thinking_delta` events with an empty string.